Before upgrading a food-truck menu writer to the `anthropic` Python SDK 1.x, its developer counts a dozen places that look inside failed or raw Claude replies and budgets an afternoon to rewrite them all.

Most can stay untouched. In 1.x, `APIStatusError.response`, `APIConnectionError.request`, and `.http_response`, `.headers` and `.url` on raw and streaming responses are types from `httpx2`, the maintained fork of `httpx`. Their attributes are identical, so reading from them works as before. The edits are limited to `isinstance` checks and annotations that name the old `httpx` classes.

```python
print(err.response.headers)                  # unchanged
isinstance(err.response, httpx.Response)     # 0.x check, needs editing
isinstance(err.response, httpx2.Response)    # 1.x check
```

Here `err` is a caught `APIStatusError`. One separate 1.x change does affect reading: on `.with_raw_response` results, `.text` became `.text()` and `.content` became `.read()`, both awaited on async clients.